**Does this agent follow Anthropic's security recommendations?**

A developer about to launch an agent on Claude Managed Agents (beta) can have Claude Code answer that question, covering the agent's environments and vaults along with the agent. Two preparations come before the check: bring Claude Code up to date, and configure the `ant` CLI for the agent's workspace. The comparison against Anthropic's deployment security guide is then made by a command of the Claude API skill bundled with Claude Code:

```text
/claude-api managed-agents-secure
```